**404 responses from Get Review Notice**

Get Review Notice (`GET /v1/compliance/review/notices/{notice_id}`, a beta Compliance endpoint of the Claude API) returns the same 404 in two situations. One is that no notice with the given ID exists. The other is that the notice is one the calling API key can't list. A review notice is a message from Anthropic to an organization, and the 404 gives no way to tell a missing notice from one outside the key's reach.